**Q: I thought rewinding in Claude Code wipes out both the chat and my file changes. Can I undo only one of them?**

You can choose. Open the rewind menu by double-tapping Escape on an empty prompt. Every user prompt creates a checkpoint that you can revert to, and the menu offers three restore options:

- **Restore code and conversation** rolls back both together.
- **Restore conversation** rolls back just the chat.
- **Restore code** rolls back just the files.

So if the edits were bad but the discussion is worth keeping, pick "Restore code". If the files are fine and only the chat went astray, pick "Restore conversation".